# The Orchestrator-Workers Pattern

Orchestrator-workers is a way to arrange several LLM calls around one task. A central model, the orchestrator, reads the task and decides which subtasks are worth doing. Other calls, the workers, each carry out one of those subtasks. The Claude Cookbook recipe "Orchestrator workers", published December 19, 2024, implements the pattern in Python with the `anthropic` package.

What defines the pattern is that the breakdown is decided at runtime and follows the input. In the recipe's example, a request for a water bottle product description produced several pieces of marketing copy, among them a technical specification sheet, a lifestyle piece that appealed to emotion, and a practical piece built around benefits. Each suited a different audience and context, and the developer had not listed any of them beforehand.

The recipe names two benefits that follow from this design. Adaptability means that the orchestrator works out the best approach for each unique input. Flexibility means that the same structure moves easily to another domain when the prompts are changed.

Coordination runs through XML. The orchestrator writes its subtask descriptions in that structured format so that the program can parse them reliably. The arrangement has a weak point: when a model departs from the exact format, parsing can fail, and the recipe suggests considering JSON as an alternative.

Three kinds of work suit the pattern especially well. The first is content generation that needs multiple perspectives, such as marketing, documentation and creative writing. The second is analysis that gains from different analytical lenses. The third is problem-solving in which the right way to decompose the problem depends on the problem itself.